A Claude data export includes any voice recordings that the user has shared with Anthropic. These are recordings of voice mode conversations and dictated prompts, shared by opting in on Claude for iOS or Android with a Free, Pro, Max, or Ultra plan. The recordings come as part of the export download. Anthropic keeps shared recordings for 30 days before deleting them from its systems.